**Does an incident report get muddier without a template?**

One way to learn what a fixed answer format contributes is to take it away and compare results. Anthropic's `agent-sdk-workshop` proposes this test in its SRE / Incident Response Agent breakout, where participants look for muddier output after the change. The format being removed ships in the starter system prompt, as a template whose parts are IMPACT, TIMELINE, HYPOTHESIS and NEXT STEPS.